A poller that runs at 10:00:00 UTC and asks for everything up to that very second risks losing records for good. On Claude Platform's Compliance API Activity Feed, an activity can need up to 1 minute to be indexed, and once the lower bound `created_at.gte` moves beyond a late one, no subsequent window recovers it and nothing reports the gap. The job should therefore end its window at 09:59:00 or earlier, treating 1 minute as the documented lag rather than a suggestion. Even that margin may fall short for Security posture activities, which can take longer. The parameter to hold back is `created_at.lt`.